Important, Nit and Pre-existing are the three ranks given to findings on a pull request reviewed under Anthropic's Claude Ship. A finding runs a few sentences and covers three things: what the problem is, what triggers it, and how to fix it. The target is bugs that can break production, and multiple agents search for them. The part of Claude Ship that does this is called Code Review.